**Shaping what users read from Claude Opus 5: chat replies and agent updates**

Text from Claude Opus 5 reaches a user in two common settings, and each has its own prompting pattern.

The first is the conversational reply. Compared with prior Opus models, Claude Opus 5 answers at greater length by default, and the remedy is to ask for brevity directly. For a user-facing multi-turn product, a short instruction such as this one is effective:

```text
Keep responses focused, brief, and concise. Keep disclaimers and caveats short, and spend most of the response on the main answer. When asked to explain something, give a high-level summary unless an in-depth explanation is specifically requested.
```

The second is narration, the running commentary that an agent gives while it calls tools. Claude Opus 5 tends to state what it is about to do, and its messages in agentic sessions are often longer than those of earlier models. Here the prompt should describe cadence and shape. A pattern for quieter agents covers three moments:

- **Start:** a single sentence about the plan, given before the first tool call.
- **Middle:** a brief update only upon an important finding or a change of direction.
- **End:** a message whose first sentence answers "what happened" or "what did you find," followed by supporting detail for readers who want it.

Some products need more commentary, or commentary in a different style. The method is the same in that direction: describe explicitly what updates should look like and include examples. With Claude Opus 5, showing the wanted style tends to be more effective than listing what to avoid.